Computing YUV values by hand from red, green and blue, without OpenCV, takes three formulas. Y weights R, G and B by 0.299, 0.587 and 0.114. U uses -0.169, -0.331 and 0.500, plus 128. V uses 0.500, -0.419 and -0.081, plus 128.

```cpp
// Y = 0.299*R + 0.587*G + 0.114*B
// U = -0.169*R - 0.331*G + 0.500*B + 128
// V = 0.500*R - 0.419*G - 0.081*B + 128
```

These are the manual conversion given in the send-raw-data guide for the Windows Zoom Meeting SDK, in the Zoom plugin of anthropics/knowledge-work-plugins.